**Q: A colleague told me Claude's reminders in Claude Desktop on 3P only work inside tasks, never in a chat. Still true?**

That depends on your version of Claude Desktop on third-party (3P). A reminder is something Claude sets so that it can remind you of something or check on something later. Reminders in tasks in the Claude tab are available in version 20.12914.0 or later.

In version 20.24353.0 or later, Claude can also set reminders in two more places: in chats, and in a scheduled task's run. Your colleague's description fits versions from 20.12914.0 up to, but not including, 20.24353.0. If your organization sets the `scheduledTasksEnabled` key to `false`, Claude can't set reminders at all.